A QA engineer is writing tests for an admin panel that removes single revisions of skills. She wants to mock the server's reply so that the tests run without touching real data, and she needs to know what a successful reply contains.

The panel calls the Claude API's Delete Skill Version endpoint, `DELETE /v1/skills/{skill_id}/versions/{version}`, which returns a `DeletedSkillVersion` object. That object has three fields: `type`, `skill_version_id` and `id`. A successful response has status 200 and this shape:

```json
{
  "id": "id",
  "skill_version_id": "skill_version_id",
  "type": "skill_version_deleted"
}
```

Her mock can return this body with realistic values substituted. The `id` field is deprecated and always holds the same value as `skill_version_id`, so the mock should give both fields one value, and the assertions should read `skill_version_id`.